**Pull request description: surface mid-task reports in the release bot**

**Problem**

The release bot uses async tools on the Claude Messages API: slow calls get an immediate `tool_result` with `status: "running"`, the real outcome follows later, and Claude calls the wait tool (`wait`) when it has nothing else to do or say. With a lint job and an integration job both in flight, Claude can describe the lint outcome and then call `wait` for the integration job. Our channel posts only `text` blocks, and the lint summary can be missing from them.

**Cause**

That summary is text written before a tool call, and `wait` counts as a tool call. Some models can return such text as a `thinking` block, which is empty at their default `thinking.display`. In that case the bot has nothing to post.

**Changes**

1. Adds a `send_to_user` tool that posts a message to the channel. It follows Anthropic's sample tool of that name, which isn't tied to one model.
2. Declares the tool in `tools` on the first request of each conversation, the same way that the wait tool is declared.
3. Extends the system prompt: use `send_to_user` to report on one call before waiting for another, and reply in ordinary text when no call is running.
4. Answers `wait` calls with the text that Anthropic recommends for wait answers.

**Known limits**

- Changes 1 to 4 raise the odds that the bot receives Claude's report or reply. Claude can still write plain text and then call `wait`, so a report can occasionally go unseen.
- The recommended wait-answer text helps less on Claude Fable 5 than on the other models. Reviewers who test with Claude Fable 5 should keep that in mind when they judge change 4.